When Claude reports in Chat that it can't open a Word, Excel or PowerPoint file inside a skill, a Claude for Government user should wait a few minutes and retry in Claude Desktop. A background download may be the cause, since part of the required feature arrives that way. If the retry fails too, the next step is to contact the administrator. The feature that these file types depend on is **Advanced file analysis in Chat**.